Between the interface of an iOS app and Zoom's Meeting SDK, two intermediate stages appear in the path that the Zoom plugin for Claude describes. The iOS UI leads first to a Meeting Coordinator, the coordinator leads to a Backend Sign Service, and that service leads to the Meeting SDK. This ordering is the reference flow of the iOS architecture guide in the plugin's Meeting SDK skill, published as partner-built work in the anthropics/knowledge-work-plugins repository.